**Worked example: reading one row of an Analytics API cost report**

A Claude Enterprise administrator requests a November 2026 cost report from the Usage and Cost Analytics API, grouped by `claude_project_id` and `tags.claude_project[cost_code]` (a beta feature, header `analytics-usage-cost-2026-08-24`). The rows arrive in the response's `data` list. Here is one of them, with other `group` fields omitted:

```json
{
  "starting_at": "2026-11-01T00:00:00Z",
  "ending_at": "2026-12-01T00:00:00Z",
  "group": {
    "claude_project_id": "claude_proj_01KGp4eZNug9ri4kE35RSppq",
    "tags": {
      "claude_project": {
        "cost_code": "CC-4410"
      }
    }
  },
  "cost": {
    "currency": "USD",
    "amount": "86400.000000",
    "list_amount": "96000.000000",
    "requests": 3120
  }
}
```

*What period is covered?* `starting_at` and `ending_at` give the range.

*Whose cost is it?* The `group` object names the claude.ai project by ID and nests the project tag, a label made of a key and a value, under `tags.claude_project`. This row belongs to cost code `CC-4410`.

*How much money is it?* Both amounts are decimal strings measured in cents. Dividing by 100, `"86400.000000"` is $864.00 USD and `"96000.000000"` is $960.00 USD. The `cost` object also carries `currency` and a `requests` figure of 3120.

*Which amount gets charged to the department?* The $864.00 one. `amount` reflects discounts but not credits, and it is the field meant for charging departments, although it might differ from the invoice. `list_amount` shows what the usage costs at list prices. If the organization has a seat-based Enterprise plan, usage covered by seats is absent from both numbers.

*What about rows with gaps?* Since the report has a row for every project and value combination with usage or cost, others may show `null` for the project, the tag value, or both.